A hobbyist who keeps a small weather sensor on her home Wi-Fi opens its maker's website inside Claude Desktop and wants the page to talk to the sensor sitting on her windowsill. She wonders whether a site opened there can reach anything on her own network at all.

It can, with her permission. Claude Desktop's built-in browser now lets a user allow a site to reach their local network. The permission is a per-site setting, so her choice applies to the sensor maker's site, and each other site has its own setting. The browser asks her the first time the HTTPS site tries to reach a device on her network or an app on her computer, and she decides whether to allow it.